**I assumed that when a trusted device gets a new key, there's nothing to look for beyond enroll and revoke events. Is a key change logged at all?**

It is logged, under a dedicated type. In the Compliance API's activity feed, `GET /v1/compliance/activities`, a `trusted_device_credential_rotated` activity records that a trusted device's identity-verification credential was rotated to a new key. Trusted devices are the ones a user has enrolled to confirm their identity for sensitive actions.

The activity's `trusted_device_id` field, a string such as "tdev_...", identifies the device whose credential was rotated. If your monitoring only watches `trusted_device_enrolled` and `trusted_device_revoked`, add `trusted_device_credential_rotated` to see rotations too.